Dana builds a console for a security vendor and lights a "Red Team Access" badge whenever a customer's cyber standing reads active. The badge appears for a customer who holds no tier.

On the Claude API, a user profile's `programs.cyber` object reports standing in the Cyber Verification Program. The Create User Profile example response, where `programs.efs` is `null`, shows:

```json
"cyber": {
  "requirements": null,
  "status": "active",
  "tiers": {
    "a": {"status": "inactive"},
    "b": {"status": "inactive"},
    "c": {"status": "inactive"}
  }
}
```

This occurs when the profile has only the program's access to earlier models, which is not a tier. Tiers are `a` (Specialized Access), `b` (Red Team Access) and `c` (Defense Access), and none implies another, so Dana reads tier `b`. Only retrieving the profile gives the full answer, and `tiers` of `{}` does not mean inactive. `programs` is present when no user-profiles beta header is sent.